Tomás, a QA engineer, must design a fair speed comparison for a Claude API agent and is unsure how many configurations to include. The final multivariate test in the Claude Cookbook's latency optimization guide (November 2, 2026) offers a pattern.

It crossed two agent-loop options, prefetch and bigger pages, each on or off, with eight model settings: Haiku 5.5 at medium and high effort, Sonnet 5.5 at every effort, and Opus 5.5 with fast mode at every effort. That made 32 settings, each run on all 154 tasks for three rounds.

Two candidates were cut beforehand. Haiku 5.5 at low effort scored 90.4%, too far below the 95% accuracy bar for a loop change to close the gap. Opus 5.5 at standard speed was too slow for either example product. Tomás can drop his own out-of-reach settings the same way, then run every remaining combination on his full task set.